A `.plugin` file is the ready-to-install package that Anthropic's create-cowork-plugin skill delivers at the end of its workflow in Claude Cowork. The file takes the plugin's `name` from `plugin.json`, so a plugin named `code-reviewer` is output as `code-reviewer.plugin`. According to the skill, the file appears in the chat as a rich preview, where the user can browse the files and accept the plugin by pressing a button.